Writing a runbook for night-shift staff, the operations lead at an energy-grid analytics firm needs to say what to do when Anthropic sends a follow-up message about flagged usage. Her draft says "upload a reply" for everything.

The action depends on the kind of message. In Enterprise Frontier Safeguards (beta), these messages are Safety Notices. They concern one or more Safety Cases (Anthropic's requests to investigate messages) or the organization as a whole. The `kind.type` field has three values:

| `kind.type` | What it is |
| --- | --- |
| `response_requested` | A request to respond |
| `warning` | A warning |
| `question` | A question |

For `response_requested`, staff write the response file, the JSON that reports the team's finding on the Safety Case. For `question`, they contact the firm's Anthropic account team. The runbook should branch on a field such as `"kind": { "type": "question" }`.